**I block outside reads in my user settings. Could a cloned repo set the option to `false` and switch my protection off?**

It can't. `permissions.blockReadsOutsideWorkingDirectories` in Claude Code (v2.1.257 or later) is a Boolean where a `true` in any settings file takes effect, and `false` counts the same as leaving it out. A repository is able to enable the block for itself, but it has no means of cancelling yours.

```json
{
  "permissions": {
    "blockReadsOutsideWorkingDirectories": true
  }
}
```

The key is unset by default. When no file sets it to `true`, reads outside your working directories are governed by whichever permission mode you're in.